An insurance-quote aggregator is moving its browsers off the application server and will connect to them by a DevTools URL. The lead developer worries that the address allowlist and the human approval step will have to be rewritten to run on the browser machines. The agent uses the beta browser toolset in the Claude Python SDK with `claude-opus-5-6`.

After the move, those browsers count as remote. A remote browser is one that doesn't share a filesystem with the process running the SDK. Three examples are a browser in another container, one reached at a DevTools URL, and one from a hosted browser service. With any of them, the URL policy, request interception, and the `confirm` callback still run in the developer's own process, so they stay where they are. The SDK's shipped path checks, however, don't protect a remote browser. This holds in TypeScript too.